**Why does the amount of thinking jump around between my Claude API calls? I haven't changed any settings.**

If you're using adaptive thinking, that variation is expected. In this mode Claude determines its thinking allocation dynamically, so the number of thinking tokens differs from one request to the next. Avoid assuming a fixed amount of thinking per call when you plan. The variation matters because thinking tokens are billed as output tokens, are a subset of `max_tokens`, and count toward both rate limits and the context window, which is the text the model can reference for a response. Every response has a `usage` field that reports what that particular request consumed.